**Q: I'm reading through Anthropic's openshell-policy quickstart for Claude Managed Agents and got to `dispatcher/hook.sh`. Could you walk me through what it checks, and in what order?**

The hook has four steps. `admit` takes the profile (the kind of agent) from the operator's map, reads the agent using the session's token, checks that agent against the profile, and refuses the session if a stop covers it. `policy` supplies a starting policy proved to lie inside the signed ceiling, the file that caps a profile's network access. `verify` proves the live policy of the NVIDIA OpenShell sandbox, whether that sandbox is new or already existed. `start` makes one last check for a stop. Stops come from the quickstart's kill switch, `agentpolicy stop`.